Between 5 and 10 recently signed agreements is what a contracts team is asked to supply when setting up Anthropic's commercial-legal plugin. Larger sets are preferred, and 20 agreements give a clearer pattern. An escalation matrix is requested too, where one exists. The team can hand these seed documents over as Google Drive links, file paths or CLM (contract lifecycle management) record IDs. The request is a step in the cold-start-interview skill from anthropics/claude-for-legal.